**How do I find out what's actually wrong with my CA? MCP tunnel setup for Claude Enterprise says `the CA that you supply is not usable`.**

Read past that phrase: the rest of the message names the requirement that your certificate authority (CA) doesn't meet, and meeting it is the fix. Sometimes that takes a new CA. In that case, if no install uses the CA that setup refused, have an Owner revoke it before you add the new one. The order matters because a tunnel holds two CAs at most, and the revocation frees a place. The condition matters as well: revoking a CA that an install still uses makes that install's requests fail immediately.